**A single route for tool calls in anthropics/commerce-agents**

Whether a commerce agent from the anthropics/commerce-agents repository runs on the Messages API runtime, through the Agent SDK toolset or behind the MCP server, its tool calls end up in one shared method, `execute`, which never raises an exception. That method is reached through an executor specific to the agent's role. A shopping agent uses `ShoppingToolExecutor` from `shopping_agent/executor.py`, a merchant agent uses `MerchantToolExecutor` from `merchant_agent/executor.py`, and each of them rests on `BaseToolExecutor` in `commerce_common/execution.py`.